**Worked example: a finance session with the Chariot plugin for Claude**

Suppose a member of a nonprofit's finance team wants to bring donation records up to date and then prepare a report. She uses Chariot, a plugin for Claude that handles nonprofit gift processing. The steps below pair capabilities from the plugin's listing with the listed tools whose names match them.

1. **Connect.** She connects the nonprofit's Chariot account to Claude.
2. **Look up donations.** She asks about existing gifts. The listed tools include `get_donation` and `count_donations`.
3. **Add and correct records.** The plugin lets her create donations, edit donation details and process checks received by mail. The tool list has `create_donation` and `delete_donation`.
4. **Reconcile.** She reconciles donations, and she can read deposits, ledger transactions and invoices as she works. The tools `get_deposit` and `get_invoice` match two of those record types by name.
5. **Export.** To finish, she exports the data for reporting. Three listed tools carry the word export: `create_export`, `get_export` and `get_export_download_url`.

This session leaves several listed tools unused. On the payment side are `create_payment_source` and `get_dafpay_components`. For uploads there are `create_asset_upload_url` and `finalize_upload`, and for filter views there are `create_filter_view` and `delete_filter_view`. In another session she could also use the plugin to manage the custom properties and policies that automate the nonprofit's donation pipeline.